# A tour of Claude Code 2.1.285 by where it runs

Claude Code is used in more places than a local terminal, and release 2.1.285 made separate changes for several of them. This tour takes them one stop at a time.

The first stop is VS Code. Claude in the panel gained an on-demand diagnostics tool for reading the current errors and warnings in the Problems panel whenever needed, rather than only right after it edits a file. A restored tab also shows a note beneath its last message when a window reload interrupted it and no reply is coming.

Cloud sessions come next. With `MCP_DISCOVERY_CACHE=1` set in the cloud environment's variables, as opposed to a settings file, connectors' tool lists are reused once a session restarts. Caching ended for other MCP servers, which connect at startup.

Remote Control clients lost one command. The release changed `/claude-api` so that these clients cannot run it.

Sessions on Bedrock, Vertex and Mantle perform model checks when Claude Code starts. From 2.1.285, those checks identify themselves as Claude Code, matching the tool's other requests.

The last stop is Code Review, which reviews pull requests and reports through a check run. That check run was improved to state when the repository's REVIEW.md file wasn't applied. The two examples given for this are a very large pull request and a REVIEW.md that is a symbolic link.